A maintenance planner photographs a faded floor plan pinned in the office and attaches it, hoping to get a map of the machines into the daily report. Many labels are tiny or washed out. The daily-production-report skill in Claude for Manufacturing has Claude mark each label `clear` or `unsure` and then set `read_confidence` for the drawing. It is `clean` when every label is clear, `partial` when some are unsure, and `poor` when more than a quarter of the machines are unsure or the text cannot be read at normal size. The quarter is a starting cutoff, not a value the plant sets. On `poor`, the skill tells Claude to stop the setup turn for the floor view, the plant schematic, and ask for a clearer plan or a larger export. Claude is told never to guess labels, so the planner needs to supply a better copy before setup continues.